On a film set, a continuity assistant tracks which hand held the coffee cup in which scene. After the first condensing of the chat, those prop details were missing when scene 40 needed them. The shoot has weeks to go, so the history will also grow long again.

Compaction on demand, a beta Claude API feature that replaces older turns with a summary written by Claude, handles both concerns. When the default summary drops something that a later turn needs, the developer can write a custom summarization prompt, here one asking for prop, costume and position details by scene. That prompt replaces the default one rather than adding to it, so it should ask for everything the summary must hold. As for regrowth, a conversation that already starts with a compaction block can be compacted again once it has become long.